Which wait is being shortened, and at what percentile? What result clears the quality bar, and what is the number? How much may one task cost? How is a difference in seconds recognized, and which candidate wins a tie? When many latency changes to a Claude API workload are compared on an eval, each of these five questions gets a written answer before anything is compared. The answers, in that order, are the five decision rules of the measured latency search.